**What can break after the normal path works?**

The demo succeeds: calls arrive, tools run, results go back. A production client still has to survive a result request that doesn't go through and a stream that ends sooner than expected. It also has to cope with an agent that stops on a refusal or an error while its scripts remain open, and with the server closing a call in the middle of the client's execution of it. These are the four failure cases for a Claude Managed Agents (beta) session with async tools, the mode in which the agent calls tools from short scripts and continues working meanwhile.